**Scope and merging of `allowedHttpHookUrls` in Claude Code**

`allowedHttpHookUrls`, the allowlist of URL patterns for HTTP hooks, covers different hooks depending on where you set it. Placed in managed settings, it covers the hooks your organization deploys. Placed in any settings file (user, project, local, or managed), it covers other hooks. The arrays from the various settings files merge into one list, and Claude Code runs a covered hook only if the hook's URL matches a pattern in that merged list.